An Organization Admin in the Claude Console is the person who gets the setup file and connects the bucket for customer-owned storage on Amazon S3, the feature that keeps Sealed Safety Data in your cloud account. That role is one prerequisite. Another is that the organization has access to Enterprise Frontier Safeguards, which is in beta. Access is visible at https://platform.claude.com/settings/programs, where the Programs page shows Enterprise Frontier Safeguards with a **Configure** button.